**Changing how long Claude Code keeps transcripts**

Thirty days is the default retention period for Claude Code's session transcripts and other application data. A developer who wants a 20-day window instead adds this to a settings file:

```json
{
  "cleanupPeriodDays": 20
}
```

The key that governs the window is `cleanupPeriodDays`. It counts whole days, the smallest valid number is `1`, and it works in user, project, local and managed settings alike. Sessions started or last continued in Claude Desktop or Cowork are an exception, since their transcripts outlast the window by default.